**Repairing a fallback credit retry by editing it**

Some failed redemptions of a Claude API fallback credit token (beta) can be repaired during the 5 minutes after the refusal. If server tools ran and the retry omitted the partial output, including the refused `content` resolves it; the reason is `continuation_only`. If the fallback model doesn't accept certain settings, delete the fields named in `remove_to_redeem`; the reason is `variant_fields_present`. If a beta, message or field no longer matches the refused request, put it back or drop the added assistant message; the reason is `body_mismatch`.